**Q: Worried about silent truncation. When my audit script loops over a Claude Admin API list in Python with a small `limit`, do I lose everything past the first page?**

No. The Admin API, which manages an organization's members, invites, workspaces and API keys from code, has four list calls in the Python SDK that fetch further pages automatically as you iterate:

- `client.organization.users.list`
- `client.organization.invites.list`
- `client.organization.workspaces.members.list`
- `client.organization.api_keys.list`

On each of them, `limit` is the page size and not a cap on the total. This loop prints every member of the organization, even though each page is sized at 10:

```python
import anthropic

client = anthropic.Anthropic()

for user in client.organization.users.list(limit=10):
    print(f"{user.id}: {user.email} ({user.role})")
```

If you want only the first ten items, stop the loop yourself, because `limit=10` won't end it.